**Q: I'm new to the Legal Builder Hub plugin. What kinds of requests is its registry-browser skill supposed to pick up?**

The registry-browser skill, part of the Legal Builder Hub plugin in Anthropic's anthropics/claude-for-legal repository, names its triggers in its description. It is meant to be used when the user says "browse", "search skills", "find a skill for" or "what's out there for". It also covers one request that isn't a search: wanting to add a new registry to the watchlist, the list of skill collections the plugin looks through. Asking "find a skill for" some legal task, or handing over a registry you'd like watched, both fall within its intended use.